**Briefing: Questions and Answers on the Claude Code Setup Plugin**

**Where is it found, and what does it do?**
Claude Code Setup appears among the plugins in the Claude marketplace on claude.com. Its listing summarizes it this way: "Analyze codebases and recommend tailored Claude Code automations such as hooks, skills, MCP servers, and subagents." To choose the integrations that it considers most valuable, the plugin examines a project's patterns, dependencies and structure.

**How many installs did it have?**
The install count displayed on its marketplace listing was 195,067.

**What does a tailored recommendation look like?**
Two cases are given in the listing. For React projects, the plugin may recommend Playwright MCP. When it detects authentication code, it may recommend security-reviewer subagents. In each case the suggestion rests on something found in the codebase.

**How many suggestions does a user receive?**
That depends on the request. After analyzing the codebase, Claude Code Setup presents the top 1-2 highest-value recommendations per category, where a category is one type of automation, such as hooks or subagents.

**Can a user see more than the top picks?**
Yes, by asking for a single type of automation. The listing's example is the prompt "what MCP servers should I use?", and a request of that kind expands the list to 3-5 options.